Oleg protected a vendor-code directory on his team's Linux host from Claude's edits, then found changed files in it a week later. He wants a list of suspects.

In Claude Desktop SSH remote sessions, setting `mode` to `ro` on an `allowedWorkspaceFolders` entry (version 2.31226.0 or later, Linux or macOS host) creates rules that are only Claude Code's own checks. Programs such as these can still change the folder:

* Shell commands on a host where Claude Code's sandbox doesn't run
* MCP servers on the host, hooks from Claude Code's configuration there, mods in plugins installed on the host, and hooks of plugins that Claude Desktop copied over
* The session's terminal, including commands that Claude runs in it
* Claude Desktop and Claude Code, which can create git worktrees inside the folder

To lock the directory, Oleg uses the host's file permissions to keep the SSH user from writing to it.